**`${CLAUDE_PLUGIN_DATA}`: a plugin's persistent directory**

`${CLAUDE_PLUGIN_DATA}` points at `data/<plugin-id>/`, the persistent directory of a Claude Code plugin. It sits under the plugins root, which is `~/.claude/plugins` unless you set `CLAUDE_CODE_PLUGIN_CACHE_DIR`, and its name comes from the plugin ID. Claude Code creates the directory on first use and keeps it across updates. Uninstalling is different: by default, the directory is deleted when you uninstall the plugin's only remaining installation. `--keep-data` is one of the cases in which it is kept.